`Anthropic.InternalServerError` matches every 5xx response in the Claude TypeScript SDK, where error classes are properties of `Anthropic`. The broader `Anthropic.APIError` covers error responses, error events in a stream, client timeouts, and connection failures before a response. It does not cover a dropped stream. For a status with no class of its own, such as 402, catch `APIError` and compare `status`.

```typescript
try {
  await callClaude(); // your function
} catch (err) {
  if (err instanceof Anthropic.InternalServerError) { /* 5xx */ }
  else if (err instanceof Anthropic.APIError && err.status === 402) { /* billing */ }
}
```